# The Zoom Plugin's Preflight Runbook for Contact Center on iOS

Anthropic's GitHub repository anthropics/knowledge-work-plugins holds a partner-built Zoom plugin, a Claude plugin for planning, building and debugging Zoom integrations. Among its files is `skills/contact-center/ios/RUNBOOK.md`, titled "Contact Center iOS 5-Minute Preflight Runbook". It is a short checklist to work through before deep debugging of a Zoom Contact Center integration on iOS. The runbook describes itself as a recommended operational convention and not a required skill file; the skill is entered through `SKILL.md`.

The runbook has eight numbered parts, taken in this sequence:

1. Confirm the integration surface.
2. Confirm required credentials.
3. Confirm lifecycle order.
4. Confirm event and state handling.
5. Confirm cleanup and upgrade posture.
6. Run quick probes.
7. Apply the fast decision tree.
8. Consult the source checkpoints, which are links to the official docs and paths to raw docs in the repo.

The first part, the integration surface, asks the developer to confirm the channel target and the integration mode for iOS. The runbook notes here that the Contact Center app path and the web embed path follow different lifecycle rules. For mobile SDKs it adds two more items to verify: the native service lifecycle and the order in which listeners are registered.

One caution applies to the checklist as a whole. The runbook warns that SDK and API names can drift from one version to another. It therefore asks developers to validate current names against the docs or raw docs before a release, and to re-read the release notes for renamed or deprecated methods before an upgrade.